# Glossary: operating interfaces with Claude Sonnet 5

**Computer use.** The capability that lets an agent operate a user interface, working from images of the screen. Claude Sonnet 5 supports it in two forms, listed next.

**`computer_toolset_20260801`.** The toolset through which Claude Sonnet 5 supports computer use.

**`computer_20251124`.** A tool version for computer use that Claude Sonnet 5 also supports.

**`browser_toolset_20260801`.** The identifier of the browser use tool. Claude Sonnet 5 supports it for tasks that take place inside webpages.

**Maximum resolution.** The ceiling for computer use on Claude Sonnet 5, which is 2576px / 3.75MP (MP stands for megapixels). The capability is not tied to one screen size and works across resolutions up to this ceiling.

**1080p.** The image resolution that gave a good balance of performance and cost in Anthropic's internal computer use testing. It is a reasonable first setting when nothing argues for another.

**720p and 1366×768.** Two lower-cost resolutions with strong performance on Claude Sonnet 5. They are meant for workloads that are particularly sensitive to cost.

**Effort.** A parameter that trades intelligence against token spend. On Claude Sonnet 5 its levels are `low`, `medium`, `high`, `xhigh` and `max`, and the default is `high`. For computer use it is a second dial next to resolution, since experimenting with it can help tune how the model behaves.

**Your own testing.** The way to find the ideal settings for a particular use case. The 1080p result came from Anthropic's internal tests, so a team building on Claude Sonnet 5 should try resolution and effort settings on its real tasks before settling on them.